**What actually separates Time Capsule from Archives in TRES Finance? Both seem to give me old balances.**

They get there differently, as the tres-report-advisor skill in the TRES Finance plugin explains. Running Asset Balances with Time Capsule produces a `HISTORICAL_BALANCE` report type in the backend, and it reconstructs what the balances were on the chosen date even if no commit was taken that day. Asset Balances - Archives, API type `ARCHIVED_BALANCES`, works only from a real commit snapshot, so one has to exist. In practice, if your target date has no commit, Archives will have no data for it while Time Capsule will still return balances.